The Message Batches API is where Claude Haiku 5.5 can produce up to 300k output tokens, provided the request includes the beta header `output-300k-2026-03-24`. Both parts are required: the batch route and the header. The capability is in beta. On the synchronous Messages API, `claude-haiku-5-5` has a maximum output of 128K tokens. Batch API requests for this model also carry a 50% discount on input and output.